On Monday morning, a web developer at a travel agency reports that Claude Code refuses every file edit on her freshly issued laptop. Her colleagues on older machines have no trouble. The administrator, Tomás, had recently added a check through the Enterprise Admin Console.

The check is a hook, a command that Claude Code 2.1.336 or later runs on the developer's computer. The console delivers the hook setting but doesn't install the program that the hook runs. Tomás's hook matches `Write|Edit|NotebookEdit` and has `"onFailure": "block"`. When the program is missing and `onFailure` is `block`, Claude Code blocks each tool call that the hook matches, which here means every Write, Edit, and NotebookEdit call.

The fix is to install the program on the new laptop at the path that the hook names, and to do the same on each computer before delivering a hook.